**Q: I've told Claude about my task and asked for help with a delegation plan. What should we actually talk through?**

The Delegation exercise in Claude Academy's AI Fluency Framework Foundations course suggests three areas to explore with Claude. Begin with the vision: what the task is meant to achieve overall, and what a good result would look like. Move on to the breakdown, identifying the separate pieces of work needed to get there. Finally, ask which of those pieces call for human expertise, creativity or judgment. After that discussion, you and Claude put together a simple plan that divides the work according to your strengths and the AI's strengths.